**`BetaSystemMessageParam` in the Anthropic Python SDK v2**

`BetaSystemMessageParam` is the system-role member of the beta `BetaMessageParam` union for Claude API messages in Python SDK v2. It holds the keys `clear_at` and `output_config`, so a user or assistant message can't have them. Its `content` key is optional, which makes pyright report `message["content"]` on a `BetaMessageParam`. Read the value with `message.get("content")`, or first check that `message["role"]` is not `"system"`. Both changes concern type checking only and are limited to the beta types.